Lena produces show notes for a podcast network with Claude. A form in the Claude Console asks her to identify the encryption key her team made in Google Cloud, and she has started assembling a long path by hand from the project, ring and key names she remembers.

Retyping is unnecessary. For customer-managed encryption keys (CMEK) with Google Cloud KMS, the person adding the key in Claude supplies its full resource name, and Google Cloud provides that string ready-made. In the Google Cloud console, Lena goes to the key ring details page, opens the key's **Actions** menu and clicks **Copy resource name**. What she copies has this shape:

```text
projects/<your-project-id>/locations/<region>/keyRings/<your-keyring-name>/cryptoKeys/<your-key-name>
```

The four variable parts are the Google Cloud project ID, the key's location, the key ring's name and the key's own name.